Being operated by Anthropic does not give a cloud platform the first-party Claude API's 128 MB allowance for Messages and Token Counting. A 60 MB Messages request fits at `https://api.anthropic.com` but is larger than the 32 MB that Anthropic-operated cloud platforms support for those endpoints. The platforms with that 32 MB maximum are Claude Models on Google Cloud (Anthropic managed), Microsoft Foundry, and Claude Platform on AWS; check the chosen platform's documentation for its current value.